Suppose a team launches a large evaluation run on Claude's Message Batches API and notices, minutes later, that every request uses the wrong prompt. As long as the batch is still being processed, it can be called off. In Python, the team passes the batch's `id` to one SDK method and gets the Message Batch object back:

```python
import anthropic

client = anthropic.Anthropic()

batch = client.messages.batches.cancel("msgbatch_01HkcTjaV5uDC8jWR4ZsDV8d")
print(batch.processing_status)
```

That method, `client.messages.batches.cancel`, sends the request to the API's cancel endpoint.